The default hold notice of the legal-hold skill, found in the litigation-legal plugin of Anthropic's claude-for-legal repository, separates what custodians (the people told to preserve material) may discuss from what they may not. Talking with colleagues about the underlying business subject matter remains allowed as needed for work. Discussing the legal notice, the litigation or legal strategy is not allowed. The template also says: "Coordinate with [legal contact] before sharing this notice with direct reports or IT."